# Change review: firewall rules for Claude Desktop on 3P with Amazon Bedrock

**Request.** Devices run Claude Desktop on third-party (3P) with Amazon Bedrock in an AWS GovCloud region. Users authenticate with a named AWS profile that uses IAM Identity Center. Proposed provider hosts:

```text
bedrock-runtime.<region>.amazonaws.com
bedrock.<region>.amazonaws.com
portal.sso.<region>.amazonaws.com
```

**Comment 1: wrong endpoints for GovCloud.** The first two lines are the standard hosts for model inference and for the control plane (model discovery). In `us-gov-*` regions, the app switches to FIPS endpoints automatically, so allow `bedrock-runtime-fips.<region>.amazonaws.com` and `bedrock-fips.<region>.amazonaws.com`.

**Comment 2: missing auth hosts.** Profile auth uses `sts.amazonaws.com` and `sts.<region>.amazonaws.com` for STS token exchange. They are needed for profile auth only, which is the case here. IAM Identity Center sign-in and token refresh need `oidc.<sso-region>.amazonaws.com` alongside `portal.sso.<sso-region>.amazonaws.com`. In-app AWS sign-in needs the same pair.

**Comment 3: SSO region.** Don't reuse the inference region in those two names without checking. `<sso-region>` comes from `inferenceBedrockSsoRegion` or the profile's `sso_region`, and it can differ.

**Comment 4: base URL.** State whether `inferenceBedrockBaseUrl` is set. Its host replaces `bedrock-runtime.<region>.amazonaws.com`. From Claude Desktop 19.28495.1 on, when it holds your own gateway's host, that host also replaces `bedrock.<region>.amazonaws.com`, unless devices use an Amazon Bedrock API key.

**Comment 5: attach the export.** The **Egress** area of the in-app configuration window computes the allowlist from current settings and exports a text file. It takes precedence over Anthropic's host tables for the version that produced it, but some hosts still have to be added by hand, including those for an AWS profile that uses IAM Identity Center.